**Are deferred tools still sitting in the system prompt in some shortened form, waiting to be switched on?**

They aren't there at all. When you mark a tool `defer_loading: true` for the Claude API's tool search tool, the API leaves it out of the system-prompt prefix. A tool that a search discovers comes in by another route: the API appends a pointer block inline in the conversation, like this one:

```json
{ "type": "tool_reference", "tool_name": "get_weather" }
```

Before Claude sees it, the API replaces that pointer with the tool's full definition. You write no expansion code. The one condition is that the `tools` parameter of your request contains a definition for every tool that a reference can match.